Enterprise Frontier Safeguards, a beta offering, needs Anthropic Human Review off, and attaching a customer-owned Amazon S3 bucket through the Claude Admin API doesn't turn review off by itself. The workspace update that attaches the bucket should therefore also carry this setting inside `inference_data_privacy`:

```json
"human_review": {"type": "disabled"}
```

If review is still on, the attach fails, and `error.details.error_code` is `human_review_on_with_external_storage`. Add the setting next to `safeguards_storage` and send both in one request.